**Q: We maintain the MCP server ourselves and would rather upgrade than add a workaround. Which version stops the "rejected Claude Code's elicitation capability" error?**

Move the server to Java MCP SDK 0.17.1 or later. If it's built with Spring AI, the releases Claude Code names in its error message are 1.0.7+ and 1.1.6+. The refusal affects Java MCP SDK 0.11.0 through 0.17.0, which can't parse the `form` and `url` elicitation modes that Claude Code declares during its handshake. The same upgrade applies when the server fails with its own wording, such as `Unrecognized field "form"`. Should anyone have added `"bareElicitationCapability": true` to the server's MCP configuration entry in the meantime, remove that field after upgrading.